Priya reviews infrastructure changes for a research team. While reading how an agent's web fetch tool is configured, she saw that tool results could be narrowed to a named list, and she looked for the same choice on the user-input side.

The `anthropic_beta_agent` data source in the Anthropic Terraform provider (public beta) has no such choice there. The data source retrieves a Claude Managed Agents agent, and its read-only block `tools.agent_toolset_20260401.configs.web_fetch.url_sources.user_input` has two options only: `all` and `none`. The two sibling blocks have four:

```text
url_sources.user_input            all, none
url_sources.client_tool_results   all, except, none, only
url_sources.server_tool_results   all, except, none, only
```

In those siblings, `only` holds a `tools` list naming the tools whose results contribute, and `except` lists the tools whose results do not. Priya can read either list for tool results, but for `user_input` she checks just `all` and `none`.